**Spending less on thinking without changing Claude models**

A developer whose Claude API bill is too high may be tempted to move straight to another model. There is an earlier step: reduce thinking and tool-call depth on the current model and measure what happens to cost and quality. The control for that is effort (`output_config.effort`), available on the Claude models that expose it. Testing its levels against an eval should happen first, with model choice left alone until those results are in.